Stop, SubagentStop and UserPromptSubmit are three Claude Code hook events, each a moment at which a user's automation can run. Stop fires when Claude finishes responding and is commonly used to verify task completion, run tests or generate summaries. SubagentStop fires when a subagent completes, which suits validating the subagent's output or triggering follow-up actions. UserPromptSubmit fires when the user submits a prompt and serves to inject sprint context, validate requests or add dynamic context.